An escape-room company wants Claude to patch the puzzle-hint files behind its booking site. The developer has to tell the owner how each fix is billed and has been hunting for a special rate for file editing.

Claude Platform's text editor tool, which lets Claude view and modify text files, is priced the same way as other tools used with Claude. A request is charged at the standard input and output token prices of the chosen model. On top of the base tokens, the tool needs additional input tokens. For `text_editor_20250728`, that is 974 tokens on Claude 4.7 and later models and Claude Mythos Preview, and 745 tokens on Claude 4.6 and earlier models.

With `claude-opus-5-6`, the estimate is the base input tokens plus 974 at that model's input price, plus the output tokens at its output price.